`/remove @Claude` takes Claude out of a Slack channel and stops it from responding there, but it deletes no Claude Tag data.

```
/remove @Claude
```

The channel's memory, routines, and past sessions stay on record, and re-adding Claude picks them back up. Routines, the scheduled and run-once tasks set up in the channel, keep firing while Claude is out of the channel, but they can't post there.